**Q: Where does the employment-legal investigation memo record what we chose not to look into, and what we couldn't get hold of?**

In two places. The memo template in the internal-investigation skill of Anthropic's employment-legal plugin puts anything explicitly out of scope, and why, under Background and Scope. That part also states the triggering event, each logged issue as a numbered allegation, the dates of the alleged conduct, and the dates the investigation ran.

Sources requested but not obtained go under Limitations in Methodology, along with any constraints. Methodology also lists the interviews conducted (witness, role, date, notes), the categories of documents reviewed with volume and date range, and other sources such as policies and HR records.